Hobbyists browsing a 3D-printing filament database want to know where each temperature came from. The developer extracts values from manufacturer data sheets and currently hunts for matching sentences with string search, which often lands on the wrong one.

Citations in the Claude API can attach a supporting passage to each extracted value. They cannot be combined with structured outputs (the API returns a 400 error), so the format is requested in the prompt. Send the sheet to `claude-opus-5-6` as a `document` block with `citations.enabled=true`, then name the fields:

```text
Extract these fields from the document: nozzle_temp, bed_temp.
Answer with one line per field in the form "field: value", and cite the document for each line. After the colon, write only the value, with no explanation or quotation.
```

The application then parses the lines into database records in its own code and checks that each field received a value and at least one citation, because the API guarantees neither.